**Arithmetic with Claude's prompt cache multipliers**

Every prompt cache charge on the Claude API is a multiple of the model's input price. Writes use the same multipliers on all current models: 1.25x for the default 5-minute duration and 2x for the 1-hour duration. Reads vary by model and top out at a tenth of the input price. A miss under either duration bills the full prefix, the repeated front of the request, at the write rate.

**Problem 1: switching duration midway.** On Claude Opus 5.5 a read costs 0.05x. A 1-hour write at 2x is therefore 40 times a read. Anthropic's test matches: moving a 100,000-token conversation from 5 minutes to 1 hour rewrote the whole prompt once, for $0.80 USD, against $0.02 USD of input on a turn served from the cache. Set the duration when the conversation opens.

**Problem 2: bridging a 21-minute pause.** Keep-alive requests refresh the 5-minute entry every 4 minutes, so this pause takes five, each costing little more than a read.

| Model | Read price | Five reads |
| --- | --- | --- |
| Claude Fable 5.1, Claude Fable 5.2 | 0.025x | 0.125x |
| Claude Opus 5.5, Claude Sonnet 5.5 | 0.05x | 0.25x |
| Claude Haiku 5.5 | 0.1x | 0.5x |

On the four models in the first two rows, a warm 5-minute cache can undercut the 1-hour duration for suitable pause patterns. Haiku 5.5 pays double the relative price of Opus 5.5 and Sonnet 5.5 for each keep-alive at list prices. A `max_tokens: 0` request did refresh its cache in a separate Anthropic test, yet Haiku 5.5 should follow the any-model rules. Those give the 1-hour duration when about 1 gap in 20 or more lasts 5 minutes to an hour and few run longer, and the default when turns are seconds apart or gaps over an hour are common.